**Posting to Teams and drafting formatted Outlook replies from Claude Desktop**

A user on a third-party (3P) Claude Desktop deployment who wanted Claude to start a new Teams chat, @mention a colleague, or send a message to a thread, channel or chat got the means to do so on 2026-07-21. Outlook reply drafts could carry a formatted body from the same date. Version v1.24012.0 brought both, the first as the Microsoft 365 Teams tools.